Suppose you open a .blend file from the community and want to know how its Geometry Nodes tree works before changing anything. Claude can describe the node groups one after another in data-flow order. Asking it to put the notes into frame labels in the node editor keeps the explanation in the file itself. Claude Desktop gets this access to the open scene from the Blender connector.